Wei has several MCP (Model Context Protocol) servers configured in Claude Code and has switched one of them off. He wants to review the list from his terminal without Claude Code reaching out to the server he turned off.

The regular commands do that as of Claude Code 2.1.238 (August 20, 2026). The release changed `claude mcp list` and `claude mcp get` to show disabled servers as `⊘ Disabled` instead of connecting to them for a health check.

```
claude mcp list
```

In the output, the server Wei switched off carries the `⊘ Disabled` mark. Since neither command connects to a disabled server, that mark says nothing about whether the server is healthy. Versions before 2.1.238 connected to disabled servers to run the check.